**I've wired up plenty of plugins and like knowing the exact tool names before I add one. What does Reprise list for working with clone requests?**

The Reprise plugin's listing on the Claude marketplace shows six tools whose names begin with `clone_request_`:

- `clone_request_analyze`
- `clone_request_content`
- `clone_request_content_write`
- `clone_request_get`
- `clone_request_search`
- `clone_request_set_active`

Note that `clone_request_content` and `clone_request_content_write` are separate entries, and that `clone_request_get` is distinct from `clone_get` and `clone_path_get`, which also appear on the listing but fall outside the request group. These six request tools belong to the `clone_` family, one of the two name families in the tool list of Reprise, a plugin for building product tours and live sales demos.